`hz-metavrx-layout-sdk` is an agent skill that ships in the Meta VR plugin, listed in the Claude marketplace. It builds multi-window Meta Horizon OS experiences with the MetaVrx Layout SDK, working in either Jetpack Compose or React Native. Framework selection, setup, anchoring, semantic offsets and window promotion are among the topics that the skill covers.